**Can I read Anthropic's "team" numbers in the elapsed-time tests as evidence about parallel agents?**

Mostly not. In those Claude Opus 5.5 runs, the team was a lead agent with a tool for starting helper agents of the same model, with no cap on how many. The lead seldom used it. Without the time changes (the urgency sentence and the elapsed-time clock), it started a helper in 5 of 300 attempts on the DRACO research benchmark, 13 of 1,479 on Humanity's Last Exam, and none of 280 on the physics set. The team results therefore largely describe the lead working by itself, under the team's own instructions and tools, rather than several agents dividing up the work.